A freelance developer named Tomasz is building a tutoring app in TypeScript, and it reaches Claude through Google Vertex. A colleague on another project mentioned that the SDK had recently picked up API support for threads of messages, but Tomasz finds nothing of the kind in his installed copy. His lockfile shows version 1.0.0 of the Anthropic TypeScript Vertex SDK.

The feature is called message threads, and his copy is one release too old for it. API support for message threads arrived in version 1.1.0 of the Anthropic TypeScript Vertex SDK, which was released on 2026-10-22, a single day after 1.0.0 came out on 2026-10-21. To get it, Tomasz raises the dependency to 1.1.0, reinstalls and checks that the lockfile now records the newer version.